`Invalid signature`, `Session does not exist` and `Permission denied` are the three common join errors listed in the Zoom plugin's Video SDK for Web reference. The first means the JWT has expired or is malformed, and the fix is to generate a new signature. The second means the host hasn't started yet, so the app shows a "waiting" message and retries. The third means the user denied camera or microphone access, and the app requests permission again.